**Checking client support on your identity provider**

Ask two questions about the OAuth authorization server behind a Claude Enterprise MCP connector. Does it support dynamic client registration? Does it support Claude's OAuth client, the one that uses a Client ID Metadata Document? When both answers are no, you need your own OAuth client. Create it by registering with that authorization server, enter the following callback URL, and note the client ID:

```
https://claude.ai/api/mcp/auth_callback
```